# Troubleshooting MCP SEP pull requests

These entries cover common problems with Specification Enhancement Proposals (SEPs), the design documents used to change the Model Context Protocol (MCP).

**The `check:seps` CI job fails.** A SEP takes its pull request's number. For PR #1850, rename the file to `seps/1850-<slug>.md`, update the header, and run:

```bash
npm run generate:seps
```

Retitle the PR `sep(SEP-1850): <description>` too. A follow-up commit is enough, so there is no need to amend or force-push.

**The PR has the `wg-support-needed` label and no status.** No working group and no Core Maintainers have agreed to sponsor it yet. It is a draft pull request for developing the proposal in the open, outside the SEP process, and `Status` stays unset until sponsorship.

**The SEP was marked `dormant`.** It went 180 days without a sponsor and its PR was closed. Dormant does not mean rejected: finding a sponsor and reopening the PR returns it to `draft`.

**The SEP is in `draft` but no formal review is happening.** The sponsor must verify that the sponsorship decision and prior discussion are linked in the PR description and then set `in-review`. The WG Lead or sponsoring Core Maintainer submits it to the SEP review queue at voting.modelcontextprotocol.io/p/seps, and release managers schedule reviews during the release cycle's review window.

**A reviewer says no SEP is needed.** Bug fixes, clarifications, editorial changes, tests, new examples for existing features, and schema fixes that do not alter behavior belong in an ordinary pull request. Amendments to the governance document use the amendment procedure instead. When the category is unclear, ask in Discord first.